**Q: How do I get the FHIR skill into Claude Code?**

Installing the FHIR Developer agent skill takes two commands in Claude Code, run in this order:

```
/plugin marketplace add anthropics/healthcare
/plugin install fhir-developer@healthcare
```

The first command adds the plugin marketplace from `anthropics/healthcare`. The second installs the `fhir-developer` plugin from that marketplace, which is named `healthcare`. After installation, the skill supplies Claude Code with specialized knowledge of the HL7 FHIR R4 standard for healthcare data exchange, including resource structures, cardinality rules and the LOINC, SNOMED CT and RxNorm coding systems.